**Walk me through the mechanics: if I implement programmatic tool calling myself with no container at all, what does Claude get and what does my app do?**

That design is called client-side direct execution. You give Claude a code execution tool of your own and describe the functions available in that environment, say `lookup_order` and `get_inventory` from your codebase. When Claude calls the tool, it passes code that uses those functions, and your application runs that code locally, where the functions are defined.

The risk comes from the same step. The code your app executes is untrusted and has no sandbox around it, and tool calls can be vectors for code injection. Use this approach only when your application can safely run arbitrary code and Anthropic's managed programmatic tool calling doesn't fit your needs.